The ElevenLabs plugin for Claude includes four triage ticket tools in its Claude marketplace listing. The plugin connects Claude to an ElevenLabs workspace for building and managing ElevenAgents voice agents, and the ticket tools are named as follows:

```
agents_create_triage_ticket
agents_create_manual_triage_ticket
agents_add_triage_ticket_comment
agents_add_triage_ticket_turn_comment
```

Two of them are named for creating tickets and the other two for adding comments.